**Worked Example: Researching One Company with the Alpha Vantage MCP Server**

Suppose an analyst has added the Alpha Vantage MCP Server to Claude from the Claude marketplace and wants a rounded picture of one listed company. The work can proceed in three passes.

**Pass 1: the financial base.** The analyst first asks for fundamentals. The server can pull company fundamentals and financial statements, along with the P/E (price-to-earnings) ratio, EPS (earnings per share), market cap and dividend yield. Three of its tools relate to this material: `COMPANY_OVERVIEW`, `BALANCE_SHEET` and `CASH_FLOW`.

**Pass 2: events and ownership.** Next comes the record of what management said and who holds the shares. With the Alpha Vantage MCP Server the analyst can ingest earnings call transcripts and check the earnings calendar for reporting dates. An IPO (initial public offering) calendar can be tracked as well. Ownership questions are served by its monitoring of insider transactions and institutional holdings, and the company's stock splits and dividends can be reviewed in the same pass.

**Pass 3: how the market is leaning.** The final pass turns to market positioning and sentiment analysis. The server scores news sentiment by ticker, so the analyst can request a score for this company's symbol. It also analyzes options chains, put-call ratios and volume/open-interest ratios.

At the end, the analyst has three sets of material from one server: valuation figures and statements, corporate events and holdings, and sentiment signals drawn from news and options data.